A change-approval form at a textile wholesaler has a box labeled "how to undo," and the engineer updating the fabric-sourcing agent has typed "reinstall the previous version." That answer is incomplete for self-hosted Claude Managed Agents.

Upgrading to 0.20.0 from an earlier release runs a migration, which alters the database schema in a way that can't be reversed. Returning to the old release might therefore require restoring a database backup, and a restore discards everything written after that backup was taken. If the wholesaler ran the new release for two days and then restored, those two days of data would be lost.

The form should state that possible loss. It should also list what has to be kept so that a rollback stays possible: the old archive, the old images and the old settings.